"Write an AI policy for my nonprofit" is all that Darnell, deputy director of a job-training organization, has typed so far. He suspects one line won't produce something his board can use.

An effective prompt to Claude has two parts. The first is context: the organization's size, the population served, any sensitive data handled, donor expectations, staff skill levels with AI, and concerns about bias. Claude Academy's example describes a youth mental health nonprofit with 75 staff and 200 volunteers. The second part lists the sections wanted:

- Governance structure, such as who approves AI tool adoption
- Data privacy and protection
- Appropriate use cases: approved, prohibited, and gray areas requiring case-by-case review
- Staff guidelines, including when to escalate decisions to humans
- Ethical considerations, such as bias detection and mitigation

Darnell adds both parts and uploads existing policies so that Claude's draft aligns with current standards.